Imported notes, notes typed by the user, and the memory of Code sessions all go unscreened in Claude Desktop on third-party (3P). The screening that version 20.12914.0 or later performs is aimed at notes that Claude itself is about to save in the Claude tab, which a Claude model on the inference provider examines first. That step, which the three kinds of content fall outside, is the check for planted instructions in memory notes.